**Q: I've done a few model integrations and they're rarely smooth. How did Quillit's go, and what were its clients most concerned about?**

A: Anthropic's case study describes Quillit's Claude implementation as straightforward and says the team quickly learned to work with Claude. Jason Deniega, Product Manager at Quillit (Civicom's qualitative research product), said, "We're very satisfied with Claude's performance and the support from our Anthropic account manager." On client priorities, Deniega said, "Accuracy and peace of mind around data concerns are top priorities for our clients, and we wanted Quillit to deliver on that promise."